**`managed-agents/knowledge-wiki`**

`managed-agents/knowledge-wiki` is a quickstart for Claude Managed Agents (beta) in the `anthropics/claude-quickstarts` GitHub repository. It works in two phases. First, it distills a document corpus into a knowledge wiki, a step performed once. After that, it answers repeated questions from the wiki at a fraction of the cost.